**Can Claude Code ping me when my cloud session or one of my agent team teammates goes idle?**

No. An idle notice, requested through the `SendMessage` tool's `notify_when_idle` input, has limits on both ends. The subscriber has to be the Claude in your main conversation, and the target has to be one of your sessions on this machine. A teammate, a subagent, or a session beyond this machine such as a cloud session is not a valid target. When Claude requests a notice from one of those, Claude Code refuses the entire call, and any message attached to the request is refused along with it. For valid local targets, both sessions need Claude Code v2.1.236 or later.